**Q: What kind of request is the tres-settings-management skill in the TRES Finance plugin supposed to handle? Any phrases that trigger it?**

Its description targets anything about organization or platform settings in TRES Finance. That covers configuration, feature flags, enabling or disabling platforms, balance diff, commit strategy, cost basis, ERP, pricing, sync boundaries, and any other operation that reads or writes a setting.

The listed trigger phrases include "get settings", "update settings", "enable platform", "disable platform", "cost basis strategy" and "set min sync date". Others on the list are "show settings", "change settings", "balance diff", "commit strategy", "configure", "turn on" and "turn off". The skill ships in the TRES Finance plugin for Claude Code and works through the TRES MCP GraphQL API.